**We need to keep token counts down. How can I tell whether Claude still routes support tickets well when I send it less text?**

Use the prompt efficiency criterion, which assesses how well Claude performs with minimal context and applies in situations where minimizing token count is crucial. Run your test tickets with varying amounts of context and record the routing accuracy at each level. The benchmark is at least 90 percent accuracy when Claude sees only the ticket title and a brief description. Because you test several amounts of context, you can also see how accuracy changes as you trim the input toward that minimal form.